A freelance event planner already talks to Claude and has read about people using an agent for status reports, decks and trackers. She has two practical questions: is it open to someone like her, and where can a beginner learn the basics?

The product is Claude Cowork, which Anthropic built to extend the agentic capabilities of Claude Code to the chat interface people already use to talk to Claude. Anthropic's article "How people are using Claude Cowork," which reports on May 2026 usage, states that Cowork is available to all Claude users, and that includes her. For learning, Anthropic offers a course called "Introduction to Claude Cowork," which it suggests taking to get started. Taking that course is the concrete first step she was looking for.